Monday is set aside for a food bank's volunteer developer to connect Claude to donation-tracking tools on the charity's private network, and she wants everything ready beforehand.

She will deploy an MCP tunnel on Claude Platform, a research preview on the Claude API that connects a workspace to private Model Context Protocol (MCP) servers. Five things must be in place:

- **A deployment target:** a Kubernetes cluster, or a VM with Docker and Docker Compose.
- **A tunnel:** created in the Claude Console, through the API, or by the Helm chart's setup hook.
- **Authentication to the Tunnels API:** programmatic access (recommended) or manual credentials.
- **One or more MCP servers** running in the private network.
- **Outbound connectivity:** to `api.anthropic.com` on 443 TCP, to the tunnel edge on 7844 TCP and UDP, and from the proxy to the MCP servers.